The `brainstorm` skill in the XMemo plugin for Claude runs a structured brainstorm grounded in XMemo, the user-owned memory that the plugin gives Claude. It recalls prior goals, constraints, decisions, and failed approaches. It then generates distinct options, tests them, and converges on a direction that the user approves.